Designing a timeline table for a shipping-container tracker, a developer needs to know which columns to keep so that each stage's opening and closing can be joined. The agent behind it processes customs forms in bulk, sometimes with several jobs in progress.

Those jobs are dynamic workflow runs in Claude Managed Agents (beta), and their stages are called phases. Two events mark a phase: `workflow_run.phase_started` and `workflow_run.phase_ended`. Each carries `workflow_run_id`, which says which run it belongs to, and `workflow_run_phase_id`, which says which phase. The ended event has one extra field, `phase_started_id`, linking that end to its start.

The table should store all three values and join on `phase_started_id`, not on position. Today phases run one at a time, in the declared order, each at most once, but the API does not promise this, so the table should allow more than one open phase.